Seeing which ActVox tasks and @mentions are waiting for the agent does not require altering any of them. The ActVox plugin for Claude offers a slash command that produces this list while leaving each task and mention in its existing state. Of the plugin's three commands, the one that does this is /actvox-inbox.